The flow passed on Mei's test server, and now she wants to see what a real user of her e-commerce connector would see in Claude, without exposing an unfinished login to customers.

Signing in with Claude, in beta for remote connectors with a Verified listing, has a test for this stage. Mei deploys her changes to the authorization server that her listing uses. In the Claude Console she opens the app from **OAuth apps**, goes to its **Settings** tab, finds her connector under **Connectors** and clicks **Test sign-in**. That lets her test with the **How do you want to sign in?** dialog box. While the OAuth app is in testing, only its test users can sign in, so she shows the Claude button on her login page only to those test users.